**How financial firms were using Claude in May 2026**

Anthropic published an article titled "Deploying Claude across financial services" on May 5, 2026. It introduced a practical deployment guide for the industry, covering each Claude product, the pre-built finance agent reference architectures Anthropic has shipped, customer examples, and an adoption playbook in three phases.

The article opens with Anthropic's account of the industry at that date. Firms were running Claude in six kinds of work: research, deal work, underwriting, claims, model reviews, and month-end close. Most of them, Anthropic said, were doing so with more than one Claude product.

Each product had its own place in that picture. Claude served for chat and research. Claude Cowork took on project-level work, meaning work that spans files and apps. Quantitative and engineering teams used Claude Code. The hours that staff spend in Excel, PowerPoint, Word, and Outlook belonged to Claude for Microsoft 365. Firms that wanted their own custom applications and agents built and deployed them with the Claude Platform and Claude Managed Agents.

Anthropic built the guide for two groups of readers. The first is AI leaders, who decide where Claude fits inside their firm. The second is the engineers who will roll Claude out.